**`ZOOM_VIDEO_SDK_SECRET` stays off the client**

`ZOOM_VIDEO_SDK_SECRET` is the required `.env` key that a Zoom UI Toolkit app uses for server-side token/signature generation, and it must not be placed on the client. The partner-built Zoom plugin in Anthropic's knowledge-work-plugins repository states the warning in its UI Toolkit reference: "UI Toolkit depends on Video SDK auth; keep `ZOOM_VIDEO_SDK_SECRET` off the client." The toolkit's authentication therefore rests on the Zoom Video SDK.